# Before you update, send, remove or sign out: a guide to four actions

Four everyday actions have consequences that the Claude Code 2.1.323 release (November 12, 2026) changed or clarified.

### Updating an artifact

An allow rule stopped being enough in two cases: when people outside your organization can view the artifact, and when Claude is unable to check who can view it. In either case Claude Code asks before the update goes ahead.

### Sending a plugin file

In claude.ai chats and in Cowork tasks, a plugin file is checked for secret keys ahead of sending. When the file may contain one, you are asked before it goes out.

### Removing a session or signing out

These two are easy to confuse, and their effects differ widely.

| Goal | Use | Effect described in 2.1.323 |
|---|---|---|
| Tidy the session list | `claude rm` | The session leaves the list. The conversation is kept, and `claude --resume` lists it. |
| Sign out on this computer | `/logout` | In a background session, as in a terminal, it signs out every session on the computer, deletes stored MCP logins and plugin secrets, and ends the session. |

The wording of `claude rm` and of the agents view was changed so that both describe removal from the list, not deletion. The `/logout` change deserves care from anyone who remembers the old behavior: the command previously had no effect in a background session, and after this release it reaches every session on the machine.